Some platforms serving Claude never get Anthropic's eligibility list for Enterprise Frontier Safeguards (EFS) and place no eligibility marks on their customers. For them, holding a bucket and key is a requirement on every individual customer, and reviewing Safety Cases is also done by the customer they belong to. This is the arrangement for a platform that Anthropic has told its customers apply directly to Anthropic for EFS.